Errors in a courier-dispatch bot on Claude Haiku 5.5 appear only after its worker restarts. The Python worker summarizes old history, keeps recent turns, and removes their reasoning in memory, but the database still holds the full originals.

Haiku 5.5 has preserved thinking on the Claude API, so replayed `thinking` blocks must match the history before them. After a restart the old blocks return, now sitting behind a summary. The strip has to be a deterministic function of the stored compacted transcript: every assistant turn older than the compaction boundary goes out without thinking. The same bytes are then sent on each later request and after any restart.

Because this harness rebuilds the transcript from a store that still contains the thinking, it needs a recorded marker to reach the same result. Saving the boundary's position with the conversation, and applying the rule on every rebuild, provides one.